**`input_data` in a Python `PreToolUse` hook**

`input_data` is the first parameter of a hook callback in the Python Claude Agent SDK. For a `PreToolUse` hook, which runs before a tool call, `input_data["tool_input"]` holds the arguments of the tool, and `input_data["hook_event_name"]` holds the name of the event. A callback can pull out a file path with a fallback to an empty string:

```python
async def protect_env_files(input_data, tool_use_id, context):
    file_path = input_data["tool_input"].get("file_path", "")
    event_name = input_data["hook_event_name"]
    return {}
```